**Honest question from someone maintaining both paths: since the OpenAI SDK route to Claude works, aren't the two equivalent? Why would I bother with the native API?**

They aren't equivalent. Anthropic intends the OpenAI SDK compatibility layer, which lets OpenAI SDK code call Claude, to stay fully functional and free of breaking changes. Its priority, however, is the reliability and effectiveness of the native Claude API.

The feature set differs too. For the best experience and everything the platform offers, including PDF processing, citations, thinking, and prompt caching, use the native Claude API. If your product needs to cite its sources or cache a long prompt, that is a reason to build on the native path and keep the compatibility layer for testing and comparing models.